**What should go in a prompt for differentiated classroom material?**

The "Differentiated materials challenge" exercise in Claude Academy's "AI Fluency for K-12 Educators" course asks you to draft a Description prompt, meaning one that communicates your vision in terms the model can act on. It should name four things:

1. The standard or learning target that the material supports.
2. The range of learners in your room.
3. At least one specific accommodation need.
4. What students will do with the material.

For a math station, you would state the target skill, describe the spread of learners who will use it, name an accommodation such as picture cues for the directions, and explain the task students complete there.